# Interview question with a model answer: wiring a tool into the Claude API

**Prompt to the candidate.** "You have built many typed APIs but never used a language model. Explain how you would let Claude look up parcel locations through a tool named `track_parcel`."

**A strong answer.**

"I would handle it like any typed interface: define the schema, handle the callback, return a result. The unfamiliar part is the caller. A language model chooses which function to call, and when, from what is said in the conversation.

"My first request carries the `tools` array and the user's message. If the response has `stop_reason: "tool_use"`, Claude wants something run. Each `tool_use` block gives me a tool name and a JSON object of arguments. My code reads both, performs the lookup, and puts the output in a `tool_result` block for the next request. A response can hold more than one `tool_use` block, for instance when the user names two parcels, so I run the tool for each.

"The follow-up request has three parts in order: the original messages, the assistant's response that asked for the tools, and a user message holding the `tool_result` blocks. I repeat the cycle while `stop_reason == "tool_use"`."

**Follow-up.** "What changes if the tool is `bash`, whose schema Anthropic publishes?"

"The handling stays the same. User-defined tools and Anthropic-schema tools are both client-executed, so I still read the `tool_use` block, run the operation in my code and send back a `tool_result`."

**Marks lost for:** leaving the assistant's response out of the second request, placing results in an assistant message, or running only the first `tool_use` block.